`--format-error` selects the output format for error responses in the Anthropic CLI (`ant`), just as `--format` does for ordinary responses. Its companion, `--transform-error`, runs a GJSON path (an expression that picks out part of the JSON) over an error response, the way `--transform` does otherwise. Both are global flags.

```sh
ant beta:agents retrieve --agent-id agent_01... \
  --format json --format-error json --transform-error '<GJSON path>'
```